**Quick check: in the Code with Claude session about the Claude Platform, the advisor strategy was the "smarter without overspending" part, yes? And did caching come up?**

Yes to both. In "Getting more out of the Claude Platform," a Code with Claude session, the advisor strategy was presented as a cost-effective way to boost intelligence. The billing said attendees would learn to "use the advisor strategy for a cost-effective intelligence boost." Prompt caching was also on the program: the live demos were to show "what great prompt caching looks like." Both topics sat within a session about applying Anthropic's latest platform capabilities, whose stated goals were to cut cost, manage context and boost intelligence.